An outright denial, rather than a prompt, for any host missing from the Claude Code sandbox's network allowlist comes from `sandbox.network.strictAllowlist`. You can set it in `~/.claude/settings.json` or in managed settings, but not in project or local files. An organization that wants the allowlist for sandboxed Bash commands locked to the settings it deploys uses a separate key, `sandbox.network.allowManagedDomainsOnly`, which has no valid location other than managed settings.